**Win32 integration with the Zoom Video SDK for Windows**

Win32 is one of three UI framework options that the Zoom plugin's `video-sdk/windows` skill describes for the Zoom Video SDK, alongside WinForms and WPF. A Win32 app uses the SDK directly and displays video with the Canvas API, in which the SDK renders to an HWND, a window handle. The skill says this approach has the best performance of the three. WinForms and WPF apps, by contrast, reach the SDK through a C++/CLI wrapper.